**Q: Which QuickBooks vendors end up on the year-end 1099 list in the tax-season-organizer skill, and what gets recorded?**

The skill, from Anthropic's small-business plugin, starts with all bill payments and checks to vendors for the full tax year, January 1 to December 31. It keeps vendors whose type is "1099 eligible", if the user has tagged them in QuickBooks, or whose category is consulting, contract labor, subcontractor, freelance, design, legal, accounting, marketing or staffing.

For each vendor it captures the name (legal name if available), the EIN or SSN from the vendor profile, which indicates a W-9 on file, total payments for the year, payment dates and amounts for cross-reference, and the vendor type or 1099 eligibility flag.